**`budget_reached`, then `workflow_run.status_ended`, then nothing. Just wait longer?** *My Claude Managed Agents (beta) session paused at its budget while a dynamic workflow run was open. The run has since ended, and I expected the agent's summary.*

Waiting won't produce it. Ordinarily the server sends the agent an ending notice when a run ends, and the agent takes a turn on it. When a run ends while the session is paused at its budget, the agent gets that turn only after you raise or remove the budget.

Handle `budget_reached` in your own code, because a loop that only waits for `end_turn` will sit there. Once you've changed the budget, the work is done at a `session.status_idle` with `end_turn` and no run open.